An organization verified for Claude Mythos 5, Anthropic's separately offered model for defensive cybersecurity workflows, and a team building on Claude Fable 5 end up reading the same document when each looks for its model's system card. One card serves the two models jointly. It is hosted on Anthropic's main website as the Claude Fable 5 and Claude Mythos 5 system card, at anthropic.com/claude-fable-5-mythos-5-system-card.